The `legal-clinic` plugin in Anthropic's Claude for Legal repository includes three agents for routine case work. Clinic Deadline Tracker adds, reports, updates and closes case deadlines, with malpractice-aware warnings. Case Status Summarizer writes a case's status by audience: client, professor or court-ready. Client Letter Drafter handles routine client correspondence such as appointment confirmations, document requests and updates. The commands, in that order:

```
/legal-clinic:deadlines
/legal-clinic:status
/legal-clinic:client-letter
```

What they write is a draft for attorney review.